**Claude Code agent team, everything in one terminal. How do I message just one teammate?**

Use the agent panel, which lists teammates below the prompt input in the lead's terminal. When all teammates run inside your main terminal, you are in the in-process display mode of agent teams, which is an experimental Claude Code feature. Three steps get you to a single teammate:

1. Press the up and down arrow keys in the agent panel to select the teammate.
2. Press Enter to view it.
3. Type your message, which goes directly to that teammate.

The lead, the session that coordinates the team, doesn't have to relay it. In-process mode works in any terminal.